How does a developer on bedrock-runtime turn on summarization that leaves recent turns untouched? The value `compact-2026-09-04` is usually described as a beta header, but on this platform it is sent as part of the request body. The call itself goes through the InvokeModel API. Together, those two points describe access to keep-tail compaction for Claude on Amazon Bedrock (bedrock-runtime), where the feature has beta status and works on select models.